A financial planner learns that a couple she serves intends to retire earlier than planned. She needs to revise their plan and get a quick picture of the household before they meet. Claude for Financial Advisors, Anthropic's suite for advisors, includes two relevant connectors, which give Claude access to providers' tools. The Conquest Planning connector brings Conquest's Strategic Advice Manager planning engine into Claude, so advisors can create new client plans, review and apply strategies, update existing plans and prepare for client meetings in one place. The Envestnet connector lets advisors summarize Tamarac accounts and households in natural language, with a financial plan snapshot from MoneyGuide. If the couple's plan is in Conquest, she can update it through that connector. If their accounts are in Tamarac, Envestnet's connector summarizes them.